**A note to a new teammate: reading our Claude calls in Ruby**

Welcome. Our app calls the Claude API through the Anthropic Ruby SDK, and the calls don't all look alike. Here is why.

You will find messages written in two styles:

```ruby
anthropic = Anthropic::Client.new

message = anthropic.messages.create(
  max_tokens: 1024,
  messages: [{role: "user", content: "Hello, Claude"}],
  model: :"claude-opus-5-6"
)

message = anthropic.messages.create(
  max_tokens: 1024,
  messages: [Anthropic::MessageParam.new(role: "user", content: "Hello, Claude")],
  model: Anthropic::Model::CLAUDE_OPUS_5_6
)
```

These requests are equivalent. The plain hash works but is not typesafe, while `Anthropic::MessageParam` is. A third style builds a whole `Anthropic::MessageCreateParams.new(...)` object and splats it with `anthropic.messages.create(**params)`.

The `model` argument also differs between the two calls. Enum parameters in this SDK have a "relaxed" type, which means they accept a constant or its literal value. `:"claude-opus-5-6"` is allowed, and so is `Anthropic::Model::CLAUDE_OPUS_5_6`. Only the constant preserves the tagged type information that Sorbet, the type checker, can use.

On the response side you will see brackets, in the form `obj[:prop]`. Bracket access reaches every field of an SDK object, including fields the SDK doesn't know about. Pattern matching such as `message => {content: content}` is handy too, and it destructures known fields.

One behavior is invisible in the code above. Neither call sets a time limit, so each gets the default for non-streaming requests, which is 10 minutes. A request that exceeds it is retried by default, and the error class for a timeout is `Anthropic::Errors::APITimeoutError`. Search for that name when you want to find our timeout handling.